**Five needs that justify leaving the legacy Claude Enterprise usage and cost reports**

Any one of these requirements is a reason to migrate:

- Buckets must show all groups, without a top-100 cap.
- Usage and cost must be split by requesting identity (`actor` or `actor_type`) combined with further dimensions.
- Results must be sorted by a selected metric over the full range, or by time bucket.
- One codebase must also cover Claude Console organizations.
- Spend and tokens must be attributed to claude.ai projects and project tags, which requires access to project tags.

All five are met by the beta Usage and Cost Analytics API, at `/v1/organizations/analytics/usage` and `/v1/organizations/analytics/cost`.